**Review Checklist: A macOS Join Routine Against the Zoom Plugin's Pattern**

A developer who has written Swift code to join a Zoom Video SDK session on macOS can compare it with the macOS Session Join Pattern, an example in the Zoom plugin for Claude from the anthropics/knowledge-work-plugins repository. The questions below follow that example and its notes.

**1. Do the steps run in the same order?** The pattern runs from token fetch to SDK initialization, then delegate assignment, then the join, and finishes by starting video and audio.

**2. Is the token in hand before initialization?** In the example, retrieving the token is the opening statement, ahead of any SDK call:

```swift
let token = try await tokenService.fetchVideoToken(sessionName: sessionName, userName: userName)
```

**3. Are initialization and the delegate both done before joining?** The example completes these two lines first:

```swift
try videoSDK.initialize(with: initParams)
videoSDK.delegate = self
```

**4. Does the join call carry all three arguments?** The session name, the user name and the fetched token are each passed by label:

```swift
try videoSDK.joinSession(
  sessionName: sessionName,
  userName: userName,
  token: token
)
```

**5. What drives media start and stop?** The notes beside the example advise: "Keep media start/stop tied to session callbacks."

**6. What happens when the desktop environment changes or access is refused?** The same notes add: "Handle desktop device switching and permission denials cleanly."

Questions 1 to 4 can be answered by setting the developer's code next to the example's. The last two rest on the written notes, since the example function contains no code for callbacks, device switching or permission denials.